A veterinary-supplies wholesaler runs its catalog assistant on a Java backend and a PHP storefront. Neither passes any beta names, yet both still receive file lists containing `has_more`.

Both call the beta namespace on older SDK releases, which send `files-api-2025-04-14` from there even with no beta names passed. Migrating means calling the Files API's stable namespace:

| SDK | Replace | With |
| --- | --- | --- |
| Python, TypeScript, Ruby | `client.beta.files` | `client.files` |
| C#, Go | `client.Beta.Files` | `client.Files` |
| Java, Rust | `client.beta().files()` | `client.files()` |
| PHP | `$client->beta->files` | `$client->files` |

Staying on the beta namespace works for migration only on releases that no longer send the header, which start at 2.59.0 for Java and 0.45.0 for PHP. Either route switches lists to `{ data, next_page }`, so the paging code in both services has to move to the `page` parameter.